**Reading `ResultMessage.usage` for prompt cache counts (Claude Agent SDK, Python)**

`ResultMessage.usage` is a dictionary on the final message of a Claude Agent SDK run, and it reports how the run used the prompt cache. Its keys include `cache_creation_input_tokens` (cache writes), `cache_read_input_tokens` (cache reads) and `input_tokens`. Because `receive_response()` guarantees that `ResultMessage` is the last event it yields, indexing the collected messages with `[-1]` retrieves it. Below, `options` is a `ClaudeAgentOptions` object.

```python
async with ClaudeSDKClient(options=options) as client:
    await client.query("Coffee, $6")
    messages = [m async for m in client.receive_response()]
    usage = messages[-1].usage or {}
    print(usage.get('cache_read_input_tokens', 0))
```